**Q: Where can I read what Claude has saved about me? I assume that page also lists the notes Claude Duet keeps.**

In Claude's new memory experience, go to Settings > Your Claude and select "Open" next to Claude's memory. If you have the older Settings layout, go to Settings > Memory. That view shows your saved memory, but your assumption about Claude Duet is off: its working notes aren't included there. To remove those notes, delete your Claude Duet data. You're on the new experience if you see Settings > Memory, or a "Generate memory from chats" setting in Settings > Your Claude.